**`plaintext_header_set` in srt-proxy**

`plaintext_header_set` is the `X-Deny-Reason` that `srt-proxy`, Anthropic Sandbox Runtime's standalone proxy, returns with a 403 when its decider allows a plain-HTTP request and also sets headers on it. Plain HTTP here means a request not read inside a TLS-terminated tunnel. Nothing is sent upstream in that case. The rule ensures that a credential never travels in cleartext and that a request never goes out without a header its allow relied on. The decider can allow such a request without sets, or the host can start the proxy with `--plaintext-header-set`.